Claire looks after the Claude Code settings for a group of developers. Reviewing the sandbox configuration, she finds a switch that loosens network isolation, and she wants to know whether it is still the right way to do this.

The switch is `sandbox.enableWeakerNetworkIsolation`. Claude Code 2.1.359 (January 5, 2027) deprecated it in favor of listing `com.apple.trustd.agent` in `sandbox.network.allowMachLookup`. The replacement looks like this in settings:

```json
{
  "sandbox": {
    "network": {
      "allowMachLookup": ["com.apple.trustd.agent"]
    }
  }
}
```

Nothing broke on release day. In 2.1.359, a value of `true` for the old setting still worked, and so did a managed `false`. Claire moves the developers who had `true` over to the `allowMachLookup` entry, and she knows that the `false` in another team's managed settings still took effect in that release.